**Half our Claude API calls stream and half are plain blocking requests, and a few use `web_search`. Which ones get the eager input flag?**

Sort them by two questions: does the request stream, and did you define the tool? When both answers are yes, `eager_input_streaming: true` is the recommended default on each user-defined tool. Streaming here means `client.messages.stream(...)`, `stream=True`, or a tool runner with streaming on. The flag makes tool input arrive as it is generated instead of being buffered.

Leave it out in three cases. On your non-streaming requests it is ignored. On server tools such as `web_search`, `code_execution` and `mcp_toolset`, it is not a valid field. And if the client has no way to handle invalid JSON, it shouldn't be set at all.